Several configurations rule an organization out of tracking Claude spend by cost code. Storing data outside the US is one, and so is routing Claude Desktop through the organization's own model provider. The others are customer-managed encryption keys (CMEK), Access Transparency, FERPA, a HIPAA configuration, minimal data retention, and zero data retention (ZDR), with ZDR for Claude Code counting too. The feature they block is tags on projects, chats, and sessions, which requires a Claude Enterprise plan. Where an Enterprise organization qualifies, nobody has to enable project tags, because they're already on.